**Q: I'm new to Zoom events. My understanding is that a webinar audience mostly just watches, and that webinars come with Q&A and a rehearsal mode that regular meetings lack. Have I got that right?**

Yes, that matches the comparison in the Meeting SDK webinars reference of the Zoom plugin for Claude, published in Anthropic's knowledge-work-plugins repository. Webinar attendees are view-only and send no video, whereas people in a meeting can share video. For audio, meeting participants have it, while a webinar attendee raises a hand to unmute. Webinars have Q&A and a practice session, and meetings have neither. One more difference is registration: it is common for webinars and optional for meetings.